**Do I need a per-model lookup table of token limits for current Claude models, or are they mostly the same?**

A default and one exception will do. The default is a 1M-token context window and a 128K-token maximum output. Those figures apply to every current Claude Fable, Mythos, Opus and Sonnet model, and to Claude Haiku 5.5. Mythos models are limited to verified organizations. The exception is Claude Haiku 4.5, which has a 200K context window and a 64K maximum output.

For live values, the Models API reports both numbers. In the Python SDK:

```python
m = client.models.retrieve("claude-opus-4-8")
m.max_input_tokens   # context window (int)
m.max_tokens         # max output tokens (int)
```